**Beginner here. `sessions.create` gave me a session object, but where does my prompt go?**

It goes in an event. With the Python SDK for Claude Managed Agents (beta), you pass the session's ID to `client.beta.sessions.events.send` along with a list of events. A task is an event of type `user.message`, and its `content` is a list holding a `text` block:

```python
client.beta.sessions.events.send(
    session.id,
    events=[
        {
            "type": "user.message",
            "content": [
                {
                    "type": "text",
                    "text": "List the files in your working directory.",
                },
            ],
        },
    ],
)
```

Put your own instructions in the `text` field. To watch what the agent does with the task as it happens, use the session event stream, which lets you follow the work in real time.